**An "allow" that does not let the action through**

A Claude Code hook can print well-formed JSON with `permissionDecision` set to `"allow"` and still see its action blocked. That happens when the hook finishes with exit code 2, the blocking exit code. Claude Code reads the fields of JSON that passes schema validation, but the block holds over the allow. Two events discard part of the output in this situation: for `Elicitation` and `ElicitationResult`, `hookSpecificOutput` is applied when the hook exits 0 and is ignored when it exits 2.